A "hold" message, as defined by the hiring-screener skill in Anthropic's Small Business plugin, goes to strong job candidates who are not first in line. It tells them they are still under consideration, roughly where things stand, and a specific date by which they will hear. The skill calls the date "the whole value of the message." It says to put the date on the calendar as part of sending and to actually follow up that day, because a hold with a broken promise is worse than no message.